A research assistant merged an imported claude.ai project into her existing one in Claude Desktop on third-party (3P), on a laptop with almost no free storage. The chats arrived, but the imported project's memory notes are nowhere in the app, and she assumes they were erased.

They weren't. **Merge into existing** copies the duplicate project's memory notes, except in two cases: on Claude Desktop versions before 6.6395.0, and when the disk is nearly full. Notes that the merge doesn't copy stay on the computer, but the app doesn't show them.

Her next step is to ask her administrator to restore the notes. Anyone who hasn't merged yet can check the app version and the free disk space first.